**Telling Claude that the branch or date has changed**

If the current branch changes mid-conversation, rebuilding `system` or the first message with the new value can invalidate Claude's earlier thinking on models with preserved thinking, Claude Opus 5.6 included. Both are therefore constructed once and resent as they are. The new value is announced once per change and stays in the history:

```json
{
  "role": "user",
  "content": [
    { "type": "text", "text": "Environment update: the current branch is now release-2." },
    { "type": "text", "text": "Run the tests again." }
  ]
}
```

In the Claude API, this takes the form of a dedicated text block in the outgoing user message, following any tool results.